**In Claude Code's usage report, how can I see who a record belongs to, and which org?**

Look at two fields of each Claude Code Analytics API record. The `actor` object names the user or API key that performed the actions, and its `type` tells you which of two shapes it has: `user_actor` carries an `email_address`, while `api_actor` carries an `api_key_name`. The first shape applies to users who authenticate through OAuth, the second to users who authenticate with an API key. The organization isn't inside `actor`; its UUID sits in a separate `organization_id` field:

```json
{
  "actor": {"type": "user_actor", "email_address": "developer@example.com"},
  "organization_id": "dc9f6c26-b22c-4831-8d01-0446bada88f1"
}
```

Branch on `actor.type` before reading the identifier.